`containerRef` is the `useRef<HTMLDivElement>` reference that drives auto-scrolling in the Zoom plugin's React `LiveTranscription` example for the Zoom Video SDK for Web. It is attached to the element holding the captions. A `useEffect` that depends on `[transcriptions]` checks that the reference is set and assigns the element's `scrollHeight` to its `scrollTop`.

```typescript
const containerRef = useRef<HTMLDivElement>(null);

// Auto-scroll
useEffect(() => {
  if (containerRef.current) {
    containerRef.current.scrollTop = containerRef.current.scrollHeight;
  }
}, [transcriptions]);
```